**Half our teams use old-style projects and half use the new ones. Two integrations?**

*Tagging claude.ai projects with cost codes. Python.*

One is enough. The Admin API project tag endpoints (in beta for eligible Claude Enterprise organizations) handle classic projects, which bundle chats and have `claude_proj_` IDs, as well as projects in the new projects experience, whose IDs start with `chan_`. Either ID goes in the same position:

```python
import anthropic

client = anthropic.Anthropic()

def set_cost_code(project_id, code):
    # project_id starts with claude_proj_ or chan_
    return client.beta.organization.apps.projects.tags.update(
        project_id,
        tags={"cost_code": code},
    )
```

Support for both kinds doesn't mean that every project is reachable. Some still return a `404` error, including projects protected with trusted devices, deleted projects, other organizations' projects, and projects that claude.ai creates for a feature of its own.